**How to retrieve a Google Cloud project's data controls with curl**

These steps read the encryption key and storage bucket settings for Claude on Google Cloud's Agent Platform through the Claude API. The endpoint is in beta, and your organization must already have proved that it owns the project.

1. Set `PROJECT_NUMBER` to the project's number, such as `123456789012`. The path takes the number, not the project ID.

2. Send the request with the required beta header:

```bash
curl https://api.anthropic.com/v1/organizations/providers/google/projects/$PROJECT_NUMBER/data_controls \
    -H 'anthropic-version: 2026-10-21' \
    -H 'anthropic-beta: google-managed-data-controls-2026-09-01' \
    -H "Authorization: Bearer $ANTHROPIC_API_KEY"
```

3. Read the five top-level fields of the 200 response: `cmek` (the customer-managed encryption key control), `project_number`, `storage` (the customer-owned bucket control), `type`, which is `"google_managed_project_data_controls"`, and `updated_at`.

4. Check the `type` inside `cmek` and `storage`. A control that reads `"disabled"` can still list retired entries. Under `cmek`, each item of `retired_keys` has `expires_at`, `external_key_id` and `region`. Under `storage`, each item of `retired_buckets` has `bucket_name`, `expires_at`, `project_number` and `region`.

5. If `storage` reads `"enabled"`, open its `status` map. Each region code points to a status whose `type` is `not_configured`, `pending`, `active`, `failed` or `suspended`. Regions that your organization is not offered may be missing, and Anthropic may add new ones.

6. Use `updated_at`, an RFC 3339 time, to see when an update last changed a control or when a region's status last changed. Three events leave it as it was: a region starting or stopping to read `suspended`, a change to `last_checked_at` alone, and the removal of a retired entry.